**Q: I was under the impression that a Claude Code workflow is all or nothing: if one of its agents goes down a useless path, the whole run has to be stopped. Still true?**

No. Claude Code 2.1.333, released on November 30, 2026, added the ability for Claude to stop one running agent of a workflow while the others continue. Suppose a workflow has several agents running and only one of them is doing work that is no longer needed. Claude can stop that single agent, and the remaining agents carry on. The ability belongs to Claude, and it applies to an agent that is currently running. Use `claude --version` to check that you have 2.1.333 or later.